Omar wants zero tolerance for failures in his weather-data MCP server. He worries that one bad call among many thousands would round down to nothing and slip through the check.

The MCP Inspector's `--load-max-error-rate` threshold does not rely on the rounded `errorRate` field. It uses the exact share of failed calls, which is `toolErrors` plus `errors`, over `requests`. A limit of `0` therefore fails on a single failure, exiting `10` with the code `load_error_rate_exceeded`:

```bash
mcp-inspector --cli <server> --method tools/call --tool-name search \
  --tool-arg query=mcp --load --load-requests 1000 --load-max-error-rate 0
```

For all Inspector load thresholds, a value equal to the limit passes. A run with no failures satisfies `0`, exactly 10 failures in 1000 requests satisfies `0.01`, and a p99 of exactly 250 ms satisfies `--load-max-p99 250`.